**I'm new to this API and only got 100 projects back. How do I fetch the rest?**

One hundred is the default page size on the Claude API's Get Chat Project Usage endpoint (`GET /v1/organizations/analytics/apps/chat/projects`, available on a Claude Enterprise plan with a `read:analytics` key). The `limit` parameter sets it anywhere from 1 to 1000 results per page.

To continue, take the `next_page` value from the response and send it as the `page` parameter on your next request. It is an opaque cursor, so pass it back as received rather than building it or treating it as a page number. Keep going until `next_page` is null, which means there are no more results.